The task description you type into a Claude Code cloud session, for example at claude.ai/code, works best when it is specific. Name the file or function involved: "Fix the failing auth test in `tests/test_auth.py`" is better than "fix tests", and "Add a README with setup instructions" is another clear request. Paste error output when you have it. Describe the behavior you expect rather than only the symptom you see.